**Troubleshooting multi-turn conversations after switching to Claude Sonnet 5.6**

Use these checks when Messages API conversations misbehave after a move to `claude-sonnet-5-6`.

**Requests fail after your code rewrites history.** Edits to earlier turns are a breaking change: moving from Claude Sonnet 5.5, they return errors by default. Whenever you send thinking blocks back to Claude Sonnet 5.6, leave earlier turns, the system prompt, and tools as they were. If you came from Sonnet 5.5 or Haiku 5.5 and the migration itself changes your prompt or tool list, introduce that change in new conversations.

**A tool must disappear mid-conversation.** Use a `tool_removal` block. Agents that clear tool results deserve their own tests too. Both points hold for every starting model.

**The response parser or the interface isn't ready for thinking.** Code from any model has to handle thinking blocks in responses. Set the thinking display if users see thinking text or the text between tool calls.

**A conversation began on another model.** Send the full history when a conversation changes models.

**You replay saved conversations.** For migrations from Sonnet 5, Sonnet 4.6, Sonnet 4.5, Sonnet 4, or Haiku 4.5, route each stored conversation through the account that produced it.

**Older tool code is still in place.** Code written for Sonnet 4.5, Sonnet 4, or Haiku 4.5 needs a look at its tool input parsing. It should also stop sending beta headers that Claude Sonnet 5.6 doesn't need, such as `context-1m-2025-08-07`.